Client identity is what Claude needs at a developer's authorization server before it can use any of the OAuth authentication types with a remote MCP server. It can come in four ways. Claude can register itself through Dynamic Client Registration (DCR). Claude can identify itself with a Client ID Metadata Document (CIMD). Anthropic can hold a client that the developer creates. Or each customer can enter their own client when they connect.